Migrating to Claude Opus 5.5 before January 22, 2027 was the path set out for Claude API users of an older Opus model. Searching a codebase for `claude-opus-4-5` finds both affected IDs, since the dated form `claude-opus-4-5-20251101` begins with the same text. The model is Claude Opus 4.5: it was declared deprecated on November 23, 2026, with its Claude API retirement planned for that January date. Users on other platforms should check the Model deprecations page for their dates.